**We send thousands of tiny calls to the Claude API. Which headers cover call count rather than tokens?**

Three response headers describe the request rate limit:

- `anthropic-ratelimit-requests-limit` gives the largest number of requests permitted within any rate limit period.
- `anthropic-ratelimit-requests-remaining` tells you how many more requests you can make before you're rate limited.
- `anthropic-ratelimit-requests-reset` is the time, in RFC 3339 format, when the request limit is fully replenished.

For a high-volume workload, read the remaining value from responses and slow down as it shrinks. Don't treat the reset time as the only moment capacity returns: the Claude API uses a token bucket algorithm, which replenishes capacity continuously up to your maximum instead of resetting it at fixed intervals.